**Q: Rejecting a whole MCP request because a header disagrees with the body seems harsh. Why not just go with the body and move on?**

Because another component may already have acted on the header. SEP-2243, the Model Context Protocol (MCP) proposal created on 2026-02-04, mirrors body fields into headers such as `Mcp-Method` and `Mcp-Name` on the Streamable HTTP transport. A load balancer or gateway might route using those header values while the MCP server executes using the body values. If the two disagree, different parts of the network are relying on different sources of truth, which can produce security vulnerabilities and error conditions.

To close that gap, servers and intermediaries that process the body MUST reject mismatched requests. The SEP records the accepted design, and the current MCP specification is authoritative.